Priya runs product for a small team and has been asked to write goals for the coming quarter. Her draft mixes lofty ambitions with percentages, and she cannot tell which line should be which. The metrics-review skill in Anthropic's product-management plugin, in the GitHub repository anthropics/knowledge-work-plugins, separates the two using OKRs (Objectives and Key Results).

An Objective is a qualitative, aspirational goal describing what the team wants to achieve. It should be inspiring and memorable, time-bound (quarterly or annually), and directional rather than tied to a specific metric. A Key Result is quantitative and tells the team whether the Objective was achieved. It must be specific and measurable, and time-bound with a clear target. Priya therefore moves her ambitions into Objectives and her percentages into Key Results beneath them.